The chart data block of the S&P Global plugin's earnings-preview-beta report template gives every chart its own `<script>` tag. Inside each tag, the call to a chart helper function is wrapped in try/catch, and the catch clause logs a `console.error` message naming the figure. The stated reason is that a syntax error in one chart must not break the others. Figure 3 shows the pattern with sample data:

```html
<script>
try {
  createRevGrowthChart('chart-rev-growth',
    ['Q1 FY25','Q2 FY25','Q3 FY25','Q4 FY25'],
    [6.0, 4.8, 3.1, 2.7]
  );
} catch(e) { console.error('Figure 3 error:', e); }
</script>
```